**Questions about accounts and the Claude Pro plan**

*I have no Claude account. Where do I start?*
Go to claude.ai in a web browser. Either enter your email address and click "Continue with email", or click "Continue with Google" if applicable. You then reach your new account through the emailed login link or by following the Google prompts.

*What does account creation require?*
You need a phone number from a supported location. To subscribe to Pro, you must also be physically located in one of Anthropic's supported locations.

*I already use Claude for free. Is my route to Pro different?*
Only the start differs. You log in to your existing free account rather than creating one. From that point, new and existing users do the same thing: upgrade through Settings > Billing, click "Get Pro plan" on the upgrade page, choose monthly or annual billing, enter payment information, and click "Subscribe."

*My organization wants Claude for our team. Should we follow the Pro steps?*
No, the Pro sign-up process is for individual consumers. An organization looking to use Claude with its team should refer to the Team and Enterprise plans.

*Will I need to resubscribe when my billing period ends?*
No. Claude Pro renews automatically by default at the end of every monthly or annual period, so access to Pro features continues without a break. You can cancel the paid plan at any time if you choose not to continue.